Omar leads a mobile team and set up a Claude project that he shared with his five developers. When he tried to bring their codebase into the project knowledge, the **GitHub** entry was grayed out, with the label **Only accessible from private projects**.

This is a restriction of Claude's GitHub integration. Repository content can go only into a private project, which means one that hasn't been shared with other people. Because Omar shared his project, the option is dimmed. To work with the codebase in a project, he uses a project he hasn't shared, selects **+** in its project knowledge section, and chooses **GitHub**. For a single question, he can also add the repository to an individual chat with **Add from GitHub** once his GitHub account is connected.